`KIT_MODEL=fake` is a setting in Anthropic's single agent loop kit, where `KIT_MODEL` determines which model is used. With this value, the kit's example runs offline:

```
KIT_MODEL=fake
```

The offline mode is intended for plumbing checks, that is, for seeing that the pieces connect and run. The kit's CLAUDE.md attaches a warning to the setting: "Its scores mean nothing." Scores from a fake run therefore say nothing about how the example performs on a real model.